Two engineers at an online retailer need to know who is behind a Claude Code session. Farid owns an artifact server elsewhere on the network. Lena writes a wrapper script that runs inside the session, and she was about to add a full cryptography dependency just to inspect the session's credential.

Their company uses a Claude Code self-hosted environment, in public beta on Team and Enterprise plans, where each session carries an Anthropic-signed JWT in `CLAUDE_CODE_SESSION_ACCESS_TOKEN`. Verification of that token happens in one of two places, and each engineer has a different one.

Farid's server is a service on the network, so it verifies the token cryptographically against Anthropic's published keys, available at `https://api.anthropic.com/v1/code/.well-known/jwks.json`. Lena's wrapper script runs inside the session, so it can use the runner binary's built-in decoder instead.